Routing simple jobs to `claude-haiku-5-5` and harder ones to `claude-opus-5-6` creates no gap in client-side traces. Requests to either model can produce OpenTelemetry spans, because Anthropic SDK tracing is available on all Claude models. The check that still matters is whether the platform lists the API you call. On Amazon Bedrock, for instance, SDK tracing is listed for the Messages API with all models, and Managed Agents is absent from that platform's list.